**Q: Old trick from my Claude Opus 4.5 days: end the messages with a partial assistant turn like `{` to force the format. Does that port to Claude Fable 5.2?**

That technique is called an assistant prefill, and it has to be replaced. When code moves from Claude Opus 4.5 or earlier to Claude Fable 5.2, express the same intent as an instruction in the system prompt. For example:

```text
Reply with a single JSON object and no text before or after it.
```

Delete the partial assistant turn once the instruction is in place.

A second change applies to the same set of starting models: tool input must be read with a standard JSON parser. If your integration picks tool arguments apart with regular expressions or string slicing, swap that for your language's JSON library.